**What order to act in when key material is exposed**

Act immediately on the issuer side: apply every leak rule that comes with setting up the issuer, and remember that the receivers those rules mention include authorization servers. Second, ask each of those authorization servers for revocation of the tokens issued to your agents. Expect some exposure to remain, since a revoked token may stay usable up to its expiry. This two-step response cuts off a leaked signing key, the key behind workload authorization grants (beta) in self-hosted Claude Managed Agents.